**The Claude app's Home tab in Slack**

The **Home** tab of the Claude app in Slack shows a person's connection details. It is opened by selecting **Claude** in the Slack sidebar and then choosing **Home**. The same tab carries a **Disconnect** control for disconnecting the Claude account from the app; disconnecting removes the account connection and deletes past conversations within 30 days.